The quote-build skill in the Claude for Manufacturing plugin normally reads the plant's ERP, NetSuite or Infor M3, for cost data when it prices a make-to-order job. When that ERP is not available, the skill has no standard cost, no actual cost and no purchase-price history. In that case it tells Claude to ask for material prices and rates directly and to label the whole cost buildup as supplied rather than sourced.